**Q: What's a "writer-verifier" setup, and is Claude Opus 5 any good at orchestrating one without the bill exploding?**

It is a multiagent pattern in which one agent produces the work and another checks it. Claude Opus 5 coordinates teams of subagents (helper agents it delegates tasks to) well. Its writer-verifier patterns are effective, and there are few cases of agents overwriting each other's work. Cost needs your attention, though. Claude Opus 5 delegates more readily than prior models, and delegation multiplies cost and time when applied to small tasks. For cost-sensitive workloads, cap delegation, for example with a deterministic limit on how many agents can be launched.